Besides its pixel buffers, the Zoom Video SDK `YUVRawDataI420` class reports metadata about each raw frame. `GetStreamWidth()` and `GetStreamHeight()` return the frame width and height as `unsigned int`. `GetRotation()` returns an `unsigned int` of 0, 90, 180 or 270. `GetTimeStamp()` returns the frame timestamp as an `unsigned long long`. These methods appear in the method table of the Raw Video Capture example in the Zoom plugin of anthropics/knowledge-work-plugins.

```cpp
int width = data->GetStreamWidth();
int height = data->GetStreamHeight();
```